Every quarter, an analyst at a beverage company builds several versions of the supply plan, then spends days turning dense model results into something the finance team and the executives can act on.

Optilogic, a supply chain listing in the Claude Marketplace, describes capabilities for both halves of that job. Its listing says it can compare multiple scenarios and run sensitivity analysis at scale, with output and critical insights auto-generated. Sensitivity analysis tests how results move when inputs change. The listing also says Optilogic can translate optimization model outputs into decision-ready formats for planners, finance and executives. The first capability covers the analyst's side-by-side versions, and the second covers the rewriting for readers who did not build the model. He connects it by adding Optilogic to Claude and signing in to a free or paid Optilogic account.